**Java and Rust dev, with one Go tool on the side. I can only find `AnthropicGoogleCloud` in Python examples. What are my equivalents?**

Each SDK has its own name for it. When you migrate from Claude Models on Google Cloud (Google managed) to Claude Models on Google Cloud (Anthropic managed), make these replacements where your code imports and creates the client:

| Language | Google managed | Anthropic managed |
|---|---|---|
| Java | `VertexBackend` | `GoogleCloudBackend` |
| Rust | `vertex::ClientBuilder` | `google_cloud::Client` |
| Go | `vertex.WithGoogleAuth()` | `googlecloud.NewClient()` |

Install the SDK package that provides the Anthropic managed client first. Copy the names exactly, because the suffixes don't always match: Rust goes from a `ClientBuilder` to a `Client`, and Go goes from `WithGoogleAuth()` to `NewClient()`.